**Q: I just installed Tribe AI's Brand Voice plugin for Claude Cowork. I assume I type my company name straight into the example file in the `settings` folder?**

No, that file is a template, and the plugin's README says to copy it. Brand Voice is a partner-built plugin in the anthropics/knowledge-work-plugins repository. For per-project settings, copy its template into your project's `.claude` folder under a new name:

```
From: settings/brand-voice.local.md.example
To:   .claude/brand-voice.local.md
```

Three things go into the copy: your company name, the platforms you have enabled, and the known locations of your brand materials. The copied file drops the `.example` suffix and belongs to the project it configures.